**Q: So my MCP tool has to ask the user a question before it can kick off a long job. Should I create the task first and ask afterward, or the other way around?**

Ask first. The MCP Tasks Extension proposal SEP-2663 (created 2026-04-27, status Final) covers servers that combine task creation with multi round-trip requests (MRTR), the mechanism from SEP-2322. Its example matches your case: a tool that requires elicitation over `InputRequiredResult` before it creates a task.

Such a server SHOULD resolve all MRTR exchanges synchronously and only then respond with a `CreateTaskResult`, the result with `resultType: "task"` that signals asynchronous processing. This is a SHOULD-level recommendation in the design as accepted, and the current MCP specification is the authority on later revisions.